**Create or link? Comparing the two ways to get a staff organization for EFS**

A company that offers Enterprise Frontier Safeguards (EFS, in beta) to its customers on Claude Platform can cover its staff through an internal organization, which is separate from the organization carrying customer traffic. It either creates that organization in the Verification Portal (https://portal.anthropic.com) or links an existing one.

*What both paths share.* You begin by selecting the customer-traffic organization in the portal, then follow the setup steps on the **Enterprise Frontier Safeguards** card under **Programs**. Neither path lets you undo the link.

*Linking an existing organization.* The main risk lies in what the organization does beforehand. Until the link exists, don't open the Verification Portal with it, don't accept terms with it, and don't request zero data retention (ZDR) for it. Any one of these can block the link.

*Creating a new organization.* Here the risks are sequence and readiness.

- If the customer-traffic organization has Legacy zero data retention (Legacy ZDR) for the whole organization, the setting carries over only when the EFS terms were accepted before the new organization was created. Creating first and accepting later means no copy.
- The copy has to be waited for. Whatever the new organization sends before Legacy ZDR is on is retained, although your other organizations see no change.
- A portal-created organization cannot send requests until it has credits of its own or a contract.
- Companies that use US-only inference need to look at each workspace in the new organization and confirm that it has this setting before the first request goes out.